**When the tool server wants proof of identity**

Tomás built a service that lets Claude look up parts in his manufacturing company's inventory. The service rejects anonymous requests, and he wonders how Claude Desktop on 3P can prove who is calling once the connector is on every device.

His administrator deploys the service as a managed MCP server, which is a connector placed on users' devices by the organization. When such a server requires authentication, Claude Desktop on 3P offers three methods: OAuth sign-in, a headers helper, or a TLS client certificate.

For OAuth, an entry can include `"oauth": true`. A headers helper is an executable, named in `headersHelper`, that prints request headers as a flat JSON object to stdout. If Tomás's service expects a token in a header, the helper is the right choice, because the entry's `headers` are meant for values that aren't secret.